**Does your MCP tunnel certificate match the corrected domain?**

A server certificate that you supplied for a Claude Enterprise MCP tunnel has to be renewed for the correct domain if it fails a check against that domain, so start a domain or ID rollout by checking it. Docker Compose installs need one more comparison, host by host: list the certificate's names and hold them against the right domain. The command for that, run in the install's deployment directory, is `sudo openssl x509 -in data/tls.crt -noout -ext subjectAltName`. With a research preview tunnel, confirm first that the release is at least 3.0.0.